A sailing instructor who codes on weekends is building the Model Context Protocol (MCP) tutorial weather server in Ruby. She wonders what her tool should send back when the weather service doesn't answer, because an empty reply would leave the model unable to tell an outage from a calm day.

The tutorial's tools return `error_response`, a helper method from the tutorial's code, whenever a request to the weather service fails. In `get_forecast` it looks like this:

```ruby
forecast_data = make_nws_request(forecast_url)
return error_response("Unable to fetch detailed forecast.") unless forecast_data.is_a?(Hash)
```

The MCP client receives this as a tool result marked as an error, which lets the model see what went wrong. A calm day is handled differently: when `get_alerts` finds no active alerts, it returns an empty list and does not report an error.